**Two engineers plan for expired OAuth tokens**

Priya and Tomás were extending a product built on Claude Managed Agents (beta, header `managed-agents-2026-04-01`). Each customer's vault held an `mcp_oauth` credential, an OAuth token for an MCP server.

Tomás suggested a scheduled job to renew tokens. Priya said the platform covers that: its periodic re-resolution of credentials refreshes an access token once it has expired.

"And when the refresh can't succeed?" he asked.

She explained that an invalid refresh token or an irrecoverable OAuth server error produces a `vault_credential.refresh_failed` event. They could subscribe to it by webhook, along with `vault.archived`, `vault.deleted`, `vault_credential.archived` and `vault_credential.deleted`. Other webhook events exist beyond those five.

Tomás wanted to email the customer on every failure. Priya preferred diagnosing first, because the right response depends on the type of error. She wrote the Python call, which wraps `POST /v1/vaults/{vault_id}/credentials/{credential_id}/mcp_oauth_validate`:

```python
validation = client.beta.vaults.credentials.mcp_oauth_validate(
    credential.id,
    vault_id=vault.id,
)
print(validation.status)  # "valid", "invalid", or "unknown"
```

In TypeScript, she added, it is `client.beta.vaults.credentials.mcpOAuthValidate(...)`.

They agreed to log the whole `vault_credential_validation` result: `credential_id`, `vault_id`, `validated_at`, `has_refresh_token`, `status`, `mcp_probe` and `refresh`. The `mcp_probe` field shows the failed handshake step, such as `initialize` with its `http_response`, and `refresh` gives the outcome of the refresh attempt, such as `no_refresh_token`.

For customers who re-authorize after an `invalid` status, the fresh tokens go into the existing credential:

```python
client.beta.vaults.credentials.update(
    credential.id,
    vault_id=vault.id,
    auth={
        "type": "mcp_oauth",
        "access_token": "xoxp-new-...",
        "expires_at": "2099-12-31T23:59:59Z",
        "refresh": {"refresh_token": "xoxe-1-new-..."},
    },
)
```